The plugin list of the Plugins API (Claude Enterprise organizations only) carries no deletion report: a deleted plugin is simply absent the next time you list. The Compliance API Activity Feed does not close the gap, since it emits no per-plugin event for removals by Git synchronization, by marketplace deletion, or by deleting a member's account or the organization. Re-list the full inventory periodically and compare it with your stored copy to catch removals.